A penetration tester spends her days linking small mistakes into a route an intruder could take. She wonders whether companies that automate defense plan to automate her kind of testing too.

Cogent, a cybersecurity startup building agents with Claude, named two next capabilities in the Cogent case study on claude.com. One is fully autonomous remediation, where systems identify and fix vulnerabilities with minimal intervention. The other is offensive security simulation, where agents replicate attacker behavior. CTO Geng Sng said: "We are exploring Claude-powered agents that simulate sophisticated attackers, chaining misconfigurations and privilege escalations to uncover attack paths before adversaries do." He added: "Our goal is fully autonomous systems, reducing millions of exploitable issues toward zero." Both capabilities were presented as work Cogent was moving toward, not as delivered features.